A math tutoring app has always told Claude how many tokens it may spend reasoning before it answers a student. After the developer switches the model ID to `claude-sonnet-5`, every such request fails with a 400 error. The requests contain this setting, where `N` is the token budget:

```
thinking: {type: "enabled", budget_tokens: N}
```

This is manual extended thinking, in which the caller fixes the reasoning budget. It was already deprecated on Claude Sonnet 4.6, and Claude Sonnet 5 removes it, so the Claude API rejects the request.

The fix is to delete that setting from requests to Claude Sonnet 5. The tutor keeps its reasoning step, because adaptive thinking is on by default for Claude Sonnet 5 and needs no opt-in. Any shared request builder that adds a `budget_tokens` value should skip it for this model.